**Projects whose conversations are remote sessions**

In Anthropic's Compliance API, a project made of remote sessions behaves differently from one made of chats. Sending a message in one of its sessions does not advance `updated_at`, which responds only to changes in the project's own record. Such a project always reports `is_private` as true and `deleted_at` as null. The `GET /v1/compliance/apps/projects` response marks these projects with `is_coordinated` set to true, while chat projects carry false.